A developer on a legal operations team is mapping out an automated research assistant and needs to know exactly which actions a patent plugin exposes before she writes up the plan for her manager.

The Clerq MCP, listed in the Claude marketplace as offering AI-powered patent retrieval and analysis, provides five tools:

```
find_similar_patents
get_patentability_triage
get_patents
natural_language_patent_search
start_patentability_triage
```

A tool here is a named action that the connected language model can call. Going by their names, three of the five concern searching for or retrieving patents: `natural_language_patent_search`, `get_patents` and `find_similar_patents`. The other two share the term patentability triage, one beginning with "start" and one with "get": `start_patentability_triage` and `get_patentability_triage`. Those five names are the full tool list she records for Clerq MCP.